**Our support tickets are all over the place, and every example I add to the Claude prompt seems to cover one more sliver. How do I cover the variety without an endless prompt?**

Adding examples is the right instinct, since they are the most effective way to improve ticket classification performance on the Claude API. The difficulty is that highly variable requests make it hard to fit enough of them into a single prompt.

Select the examples per ticket instead. Keep a dataset of examples and use a vector database to run a similarity search over it, which finds the stored examples that most resemble a given query. When a new ticket arrives, retrieve the most relevant examples and give those to Claude. Anthropic's classification recipe at https://platform.claude.com/cookbook/capabilities-classification-guide describes the approach in detail.